**To keep a complete transcript, I'd like the failed assistant turn to stay in the runner's history. Harmless, right? (TypeScript SDK)**

Not harmless if it ends up last. In the TypeScript and PHP versions of the Claude SDK tool runner (beta), adding a turn as the last message with `pushMessages()` or `setMessagesParams()` makes the runner execute that turn's tool calls. This applies to a turn that stopped with `schema_enforcement_failed`, the stop reason that models later than Claude 5.5 can give for the rare response that doesn't match its schema. Left alone, a current SDK's runner would normally skip those calls, so your push is what triggers them.

Leave that turn out of the messages you give the runner. When you want another attempt, start a new runner without it.